Which dashboard screens will ignore the new deny rules? An engineer on a piano-practice coaching app wants that list before he rewrites the AWS policies for Claude Platform on AWS.

In the Claude Console, IAM action checks apply only to requests that pass through the AWS gateway. The following never use the gateway, so they bypass those checks completely: the **Usage**, **Cost**, **Logs**, and **Spend limits** pages and the **HIPAA compliance** card.

Three more pages bypass the checks with one exception each:

- **Rate limits**: only the **Request higher limits** button goes through the gateway.
- **Agents overview**: only the list of agents does.
- **Compliance**: only the **Compliance API** toggle does.

His deny rules on IAM actions therefore won't hide those pages. The Console role still matters, though: **Logs**, **HIPAA compliance**, and **Compliance** are available to the Admin role.